**Which ready-made Agent Skills does Anthropic ship, and what IDs do I use on the Claude API?**

Four pre-built Agent Skills are available for immediate use:

| Skill | `skill_id` | What it does |
|---|---|---|
| PowerPoint | `pptx` | Creates presentations, edits slides, analyzes presentation content |
| Excel | `xlsx` | Creates spreadsheets, analyzes data, generates reports with charts |
| Word | `docx` | Creates documents, edits content, formats text |
| PDF | `pdf` | Generates formatted PDF documents and reports |

In a Messages API request, list each Skill's `type` and `skill_id` in `container.skills`, and include the code execution tool, because Skills run in its container. The four are also offered on claude.ai and some cloud platforms, but they are not available in Claude Code.